# Approvals and Their Companion Controls

Security planning for Claude Managed Agents (beta) starts from four main risks: untrusted input can steer the agent, code in the sandbox can use a credential, an open network can let data out, and Claude can take a step you did not expect. The sandbox is where `bash` and the file tools run. A deployment's security settings make each risk smaller without making it disappear.

Approvals for risky actions are listed as a control for the first two risks, and the companion controls differ in each case.

| Risk | Controls used with approvals |
| --- | --- |
| Untrusted input steers the agent | The smallest tool set; untrusted input kept away from powerful tools |
| Sandbox code uses a credential | Credentials in vaults; limited networking |

Consider the first row. A ticket tells the agent to cancel every open order. Approvals work with a small tool set and with separation from powerful tools to limit what that ticket can cause. In the second row, a script the agent was tricked into running tries to read every customer's orders with the agent's key, and approvals join vaults and limited networking.

Custom tools need separate attention. Such a tool executes inside your application, so the code you wrote determines what it can do. Its permission policy limits it as well, provided your code acts on each call's outcome.

Custom tools are one of four things the settings do not secure. Your MCP servers and your self-hosted infrastructure are two more. The fourth is a key's permissions, which you limit at the issuing service.